A manuscript-feedback service keeps a whole novella, roughly 100,000 tokens, in each conversation. The founder wants a dollar figure for changing from short to long context storage partway through.

With prompt caching, which bills a stored prompt prefix at a read price, that change means one full write at the 1-hour price. Anthropic measured it on October 21, 2026, at just over 100,000 tokens, list prices and `max_tokens` at 16:

| Model | First 1-hour request adding a turn to a 5-minute conversation | Turn reading the cache |
| --- | --- | --- |
| Claude Fable 5.1 | $2.01 USD | $0.026 USD |
| Claude Opus 5.5 | $0.80 USD | $0.020 USD |
| Claude Sonnet 5.5 | $0.40 USD | $0.010 USD |
| Claude Haiku 5.5 (long context prices) | $0.10 USD | $0.005 USD |

The next 1-hour request read everything. Picking the duration at the first request avoids the mid-conversation rewrite.